**Q: I figured I always have to send `notifications/cancelled` to stop an MCP event stream. Is that true over HTTP as well?**

Not over HTTP. The MCP Events extension as accepted in SEP-3415 (Final, created 2026-10-05) handles this per transport. On Streamable HTTP, `events/stream` is a POST that returns an SSE response stream, and the client cancels by aborting the request stream: a TCP close on HTTP/1.1 or `RST_STREAM` on HTTP/2. No explicit cancellation message is needed. On stdio, the client writes the request to stdin and receives events as JSON-RPC notifications on stdout. With no connection to close there, it cancels by sending `notifications/cancelled` with the request's `id`. The current MCP specification supersedes the SEP if this has since changed.